**Three Zoom Video SDK Web Errors Compared**

The Video SDK web troubleshooting guide in the partner-built Zoom plugin for Claude (anthropics/knowledge-work-plugins) covers errors that arise at different points in an app's life. Three of them are set side by side here.

| Error | Where it arises | What to examine |
|---|---|---|
| "SDK failed to load" | The guide's `waitForSDK()` helper | Whether the `WebVideoSDK` global exists |
| "Invalid signature" | `join()` | The JWT, SDK key or secret, and topic |
| `INSUFFICIENT_PRIVILEGES` | A caught `startVideo()` failure | Browser permission |

**"SDK failed to load"** comes from a helper declared as `waitForSDK(timeout = 10000)`, meant for modules that run before the SDK script has loaded. It tests `typeof WebVideoSDK !== 'undefined'` at 100 ms intervals, resolves once the test passes, and rejects with this message when the timeout is exceeded. Calling code looks like this:

```javascript
await waitForSDK();
const ZoomVideo = WebVideoSDK.default;
```

**"Invalid signature"** has four possible causes: an expired JSON Web Token (JWT), a malformed JWT, an incorrect SDK key or secret, or a topic that does not match the token's `tpc` claim. Expiry shows in the `exp` claim. The guide advises generating the token server-side, checking its expiration, which is typically 24 hours, verifying the topic against `tpc`, and verifying the SDK key.

**`INSUFFICIENT_PRIVILEGES`** is the type to test for when media will not start. Both `startVideo()` and `startAudio()` fail if the browser has denied camera or microphone permission. The guide's example places `await stream.startVideo()` inside try/catch, and when `error.type === 'INSUFFICIENT_PRIVILEGES'` it alerts the user with 'Please allow camera access in browser settings'.